**Q: I've got a free afternoon and have never made an API call to Claude. Is there a short course that gets me from zero to something I could put in my app?**

Claude Platform 101 on Claude Academy fits that slot. It teaches you to build on the Claude Platform, Anthropic's offering for building Claude into products, beginning with your very first API call, and its aim is to let Claude become part of your product. The course has 13 lessons and 1 quiz and takes about 1.5 hours, so it should fit into a single afternoon.